`"drop_block"` is the `prefix_mismatch_behavior` value to use after renaming an MCP connector server during a running Claude Sonnet 5.6 conversation. The rename touches `mcp_servers`, `tools` and the `server_name` of every `mcp_tool_use` block sent back, and it edits earlier turns. Send the `thinking-binding-controls-2026-08-01` beta header and this setting until the conversation ends:

```json
{
  "thinking": {
    "type": "adaptive",
    "block_binding": { "prefix_mismatch_behavior": "drop_block" }
  }
}
```

The API then drops the failing thinking blocks. Use the setting only as a stopgap, since dropped blocks can raise output tokens.